Claude Managed Agents, Anthropic's suite of APIs for production-grade agents, provides audit trails, which record what each agent did. It also integrates with the access controls a company already has. Anthropic lists "trusted governance" among its features: agents get access to real systems with scoped permissions, identity management and execution tracing built in.